# Decision guide: changing a spend limit that has `auto_raise` or `is_enabled` state

A spend limit in the Claude API's beta organization endpoints caps metered spend for one scope and period. Two of its fields, `auto_raise` and `is_enabled`, are read-only, and both affect what an admin should do before editing `amount`.

**First, check whether `auto_raise` is non-null.** An automatic raise exists only on a Claude Enterprise member's per-user limit. It is set when that member's increase request is approved automatically, and Anthropic reverts the limit some time after the raise's `expires_at`.

| Goal | Action before the revert | Result |
|---|---|---|
| Let the temporary raise end | Make no change | Anthropic reverts the limit |
| Keep a lasting new limit | Set a different amount through the API or in claude.ai | `auto_raise` becomes `null` and no revert happens |
| Confirm the current figure | Set the same amount | The raise stays and the limit still reverts |

Choosing a different amount cannot be undone by writing the raised amount afterwards, because that raise has ended for good. A new raise can begin on the same limit through a later period's automatic approval.

**Next, check whether `is_enabled` is `false`.** That value occurs on the `organization` limit when extra usage is switched off for the organization. There is no need to re-enter the cap, since `amount` is kept and takes effect again when extra usage is switched back on. Limits of any other scope, per-user limits included, always show `true`.